**What does Claude send back after I return the tool result?**

I'm about to write the last part of my handler. Should I expect another special block type, or the raw output of my function?

Expect a regular text message. Your final request to the Claude API contains the complete message history, the tool result block (your function's output, matched by ID to Claude's request) and the tool schema. Claude then responds with ordinary text that incorporates the information from your tool execution. If the user asked for the current time and your tool result held "12:47:13", Claude's reply is a text answer that uses that time. This message is the final answer in the tool use workflow.